**Fixes for credentialed `bash` and for web tools**

`bash` with a credential is risky on a Claude Managed Agents (beta) agent that reads tickets, emails or uploads. Replace it with a custom tool that does one thing. Where `bash` cannot be removed, set its permission policy to `always_ask` so that each call is approved. `web_fetch` and `web_search` raise a similar concern on an agent able to write files or change records, because webpages and search results are untrusted input. Turn those tools off, or restrict them to sites that you operate or trust.